`Resources` is the parameter of `client.Beta.Sessions.Create` through which a file uploaded with the Files API is mounted in a Claude Managed Agents (beta) session. In C#, the list entry is a `BetaManagedAgentsFileResourceParams` whose `FileID` identifies the file. Below, `meta` is the uploaded file's metadata and `meta.ID` is its ID.

```csharp
var session = await client.Beta.Sessions.Create(new()
{
    Agent = agent.ID,
    EnvironmentID = environment.ID,
    AsyncTools = new BetaManagedAgentsSessionAsyncToolsEnabledParams(),
    Resources = [new BetaManagedAgentsFileResourceParams { FileID = meta.ID }],
});
```